# How to see what a Claude API call did, using the Anthropic Go SDK

The Anthropic Go SDK returns parsed structs, which is convenient until you need the HTTP details underneath. Three tools expose them.

## 1. Capture the raw response of one call

Declare an `*http.Response` variable and pass its address to the `option.WithResponseInto()` request option. You still receive the parsed message, and the variable now gives you the status code and headers.

```go
client := anthropic.NewClient()

var response *http.Response
message, err := client.Messages.New(
	context.TODO(),
	anthropic.MessageNewParams{
		MaxTokens: 1024,
		Messages: []anthropic.MessageParam{
			anthropic.NewUserMessage(anthropic.NewTextBlock("What is a quaternion?")),
		},
		Model: anthropic.ModelClaudeOpus5_6,
	},
	option.WithResponseInto(&response),
)
if err != nil {
	panic(err.Error())
}
fmt.Printf("%+v\n", message.Content)
fmt.Printf("Status Code: %d\n", response.StatusCode)
fmt.Printf("Headers: %+#v\n", response.Header)
```

## 2. Add the debug log option while investigating

The request option `option.WithDebugLog(nil)` might help while you track down a problem.

```go
client := anthropic.NewClient(option.WithDebugLog(nil))
```

## 3. Trace requests with OpenTelemetry

For a view across many calls, register an OpenTelemetry tracer provider in your application. From then on the SDK emits one span, a trace record of an operation, for each request that it sends, and those spans can be sent on to your observability platform.

## When looking is not enough

Changing how requests travel calls for the HTTP customization options. `option.WithMiddleware` adds request middleware, and `option.WithHTTPClient` swaps the SDK's default `http.Client` for one that you supply.